Diego belongs to two groups at his company: one for all engineers, with a modest spending cap, and one for the research team, with a higher cap. The Claude apps gateway blocks him at the lower figure, and his administrator wants the higher one to count.

The setting that decides this is `group_limit_mode`, in the `admin` block of `gateway.yaml`. It applies when a developer is in several groups that have caps. The default, `min`, enforces the most restrictive cap, which is what stopped Diego. The alternative, `max`, enforces the least restrictive.

```yaml
admin:
  group_limit_mode: max
```

The field is a single value in the `admin` block, so the administrator should consider the other developers who sit in several capped groups too. Both enforcement and the `/effective` admin endpoint use this setting, so they follow the same choice of cap.